Farah's review script receives free-form paragraphs from the AI model that judges her generated code. The number is sometimes in the first line and sometimes buried at the end, so she hunts for it by hand.

The example model grader in Claude Academy's course on Claude with Google Cloud's Vertex AI specifies the reply's shape. A model grader is an AI model that assesses another output, and this one's grading prompt asks for a structured JSON object with four fields:

```
Provide your evaluation as a structured JSON object with:
- "strengths": An array of 1-3 key strengths
- "weaknesses": An array of 1-3 key areas for improvement
- "reasoning": A concise explanation of your assessment
- "score": A number between 1-10
```

With that wording in her prompt, Farah can parse the reply and read the number from the `"score"` field.